**Question:** Can I cap how many searches Claude runs in one request?

**Answer:** Set `max_uses` on the tool definition. The web search tool `web_search_20250305` in the Claude API beta Messages endpoint (`POST /v1/messages`) accepts this optional number, which is the maximum number of times the tool can be used in the API request. The smallest allowed value is 1, so 0 is not a valid setting. The definition below lets web search be used at most three times in the request that carries it:

```json
{
  "type": "web_search_20250305",
  "name": "web_search",
  "max_uses": 3
}
```